When Anthropic has stopped serving an end user in some scope and has no plan to resume service there, the end user's Claude API user profile (beta) lists an enforcement action with no next step and no expiry. The end user has no way to clear it, so `action` holds `null`. It does not end at a set time, so `expires_at` holds `null` as well. In the profile's `enforcement_actions` array, this entry is the one with `type: "ban"`.